**`ask_your_org_enabled`**

The update type `ask_your_org_enabled` appears in the `updates` array of a `ClaudeOrganizationSettingsUpdated` activity, which Anthropic's Compliance API returns from `GET /v1/compliance/activities`. It means the organization's "Ask your org" setting was changed. That setting lets members search across the organization's connected sources. The entry's `current_value` and `previous_value` are optional booleans that can be null.

```json
{
  "type": "ask_your_org_enabled",
  "current_value": false,
  "previous_value": true
}
```